# Decision guide: can a flag or variable override a Claude Code setting for one session?

Model choice, effort caps and fast mode each treat per-session overrides differently in Claude Code.

**You want a different model just this once.** Use the `--model` flag or the `ANTHROPIC_MODEL` environment variable. The order of precedence is:

1. `--model`
2. `ANTHROPIC_MODEL`
3. the `model` key in settings, even one from managed settings
4. `ANTHROPIC_DEFAULT_MODEL`, consulted only if nothing else selects a model

An `availableModels` allowlist still restricts what the flag or variable can pick.

**You want the same model every time.** Put an alias or full ID in the `model` key, for example `{"model": "claude-sonnet-5"}`. An organization default model that an admin set to override user selection takes its place when the key is in user, project or local settings.

**You want more reasoning effort than `maxEffortLevel` allows.** Don't count on the usual per-session controls to get past the cap (v2.1.267 or later). A higher level from `--effort` or `CLAUDE_CODE_EFFORT_LEVEL` is brought down to it, as is one from `/effort`, the `/model` picker, skill or subagent `effort` frontmatter, or the model's default. Moving to Amazon Bedrock, Google Cloud's Agent Platform or Microsoft Foundry doesn't escape it, since it applies on every provider. Because the check happens on the client, some requests can nonetheless exceed the cap.

**You want fast mode off for one session.** Fast mode buys speed at a higher cost per token. Set `CLAUDE_CODE_DISABLE_FAST_MODE`; the variable prevails, and a `fastMode` setting cannot re-enable fast mode for that session.